When a university lab wraps up a pilot project, its IT coordinator, Hana, wants to take the pilot's workspace off the monitoring configuration while the lab's other workspaces stay on it. The lab's Claude API organization has a telemetry destination, which is a registered OpenTelemetry destination with its own workspace list.

Hana needs Remove a Telemetry Destination Workspace from the Claude API's Organization endpoints. It removes one workspace from a destination's workspace list, using the DELETE method with both the destination ID and the workspace ID in the path:

```
DELETE /v1/organizations/telemetry_destinations/{destination_id}/workspaces/{workspace_id}
```

The shorter path, `DELETE /v1/organizations/telemetry_destinations/{destination_id}`, is a different endpoint: it deletes the destination and its workspace list. Hana includes the `/workspaces/{workspace_id}` part because she means to remove a single entry.